On some Claude Team plans, the total usage of the entire team counts against shared limits, both daily and weekly. A member who clicks "Reset for free" should expect those shared limits to stay in place afterward. That button uses a limit reset, the offer occasionally given to eligible plans to restore usage, and clearing a team's shared limits is outside what it does.